Beta headers on the Claude API allow access to experimental features and new model capabilities before those become part of the standard API. One example is `managed-agents-2026-04-01`, the beta header required for Claude Managed Agents self-hosted workers, which are processes that claim agent sessions from a queue and run their tool calls in a sandbox you host. Those prebuilt workers are in beta on every model, on both the Claude API and Claude Platform on AWS.